`method_refused` is the `X-Deny-Reason` code that srt-proxy, the standalone HTTP proxy in Anthropic's Sandbox Runtime, returns with status 405 for a `TRACE` or `TRACK` request. It applies on plain HTTP and inside a terminated tunnel alike, and the decider, the process that normally rules on requests, is not asked. A separate code, `too_many_tunnels`, comes with 503 when more TLS-terminated tunnels than the limit are open.